**`stdout` in a completed programmatic run**

`stdout` holds whatever Claude's code printed once it finishes in programmatic tool calling on the Claude API (code execution tool `code_execution_20260120` or later). It is a field of `code_execution_result`, alongside `stderr`, `return_code` and `content`. That object is nested in a `code_execution_tool_result` block:

```json
{
  "type": "code_execution_tool_result",
  "tool_use_id": "srvtoolu_abc123",
  "content": {
    "type": "code_execution_result",
    "stdout": "Top 5 customers: [...]",
    "stderr": "",
    "return_code": 0,
    "content": []
  }
}
```

This successful run has a `return_code` of 0. The outer `tool_use_id` is the ID of the `server_tool_use` block that ran the code.